Every Friday, the team behind a language-tutoring app pastes conversations into a spreadsheet and grades Claude's replies by hand. They want to build tests from real traffic in a proper tool.

OpenTelemetry tracing on the Claude API and the Anthropic SDK supports building evals from real traffic, and two partner platforms are worth comparing here. Arize AI is a unified observability and evaluation platform for AI. Braintrust is an active observability platform for agents. Both can receive Claude traces, which are full records of individual requests, over the OpenTelemetry Protocol (OTLP).

To get conversations into either one, the team configures SDK tracing or has an Admin add a destination in the Claude Console or Admin API. They also need the Full content mode (`content` in the SDK), because the default, Metadata only, omits prompts and responses.